Next month's hiring decision at a web design shop depends on how much new work is likely to be signed. The owner, Diego, has deal amounts and expected dates in GoHighLevel, his CRM (the system holding his customer and deal records), but no single estimate.

MakeBox's Sales Pipeline for GoHighLevel plugin for Claude includes a skill named `forecast-sales`, which is used when someone asks for a sales forecast. It estimates which GoHighLevel deals may close in a given period and for how much. The estimate is drawn from three things already in the CRM: the values, the dates and the chances. The skill also compares that estimate with what was won. Diego would ask Claude for a sales forecast for next month. The result describes deals that may close, so it is an estimate and not a confirmed total.